The StoreConnect connector is one of the items included in StoreConnect Agent Skills, a plugin in the Claude marketplace for StoreConnect storefronts and point of sale (POS). It appears in the "What's included" list under the name Storeconnect, and the address it connects to is `mcp.storeconnect.com`. The same list also holds the plugin's skills, slash commands and agents.